Before unpausing an agent on self-hosted Claude Managed Agents, an administrator can reset the idle time of its idle sessions, since a session past the idle limit can lose `/workspace`. In Python, that means listing sessions filtered by `agent_id` and `statuses=["idle"]` through `client.beta.sessions.list`, then passing each ID, with no changes, to `client.beta.sessions.update`.

```python
client = Anthropic()

for session in client.beta.sessions.list(
    agent_id="agent_local_011CYm1BLqPXpQRk5khsSXrs", statuses=["idle"]
):
    print(session.id, client.beta.sessions.update(session.id).updated_at)
```

Wait until the agent's status is `paused`, and run the loop just ahead of the unpause request.